**`subscriptions-never-acknowledged-http.json` (MCP Inspector test server)**

`test-servers/configs/subscriptions-never-acknowledged-http.json` configures one of the MCP Inspector's composable test servers to reproduce the `Not acknowledged` state of the subscription stream-status badge, which appears on modern-era (MCP 2026-07-28) connections. The server acknowledges the first subscription it receives and refuses each `subscriptions/listen` request after that. One subscription is therefore not enough: subscribe to a second resource to trip the badge. Run it from the root of the built Inspector repository:

```bash
node test-servers/build/server-composable.js --config test-servers/configs/subscriptions-never-acknowledged-http.json
```